**An eval with room to spare and a bill full of thinking**

Suppose a Claude API agent clears its quality bar comfortably while most of its spend goes to thinking and tool calls. Some capability can be exchanged for lower cost, though the exchange is always direct, which is why changes go one notch at a time with an eval run after each. Dropping a model tier is the last move, and it calls for a fresh effort sweep. Ahead of it comes a look for a newer model in the current tier. The opening move is reducing the `effort` setting.